**When the Bedrock model list is required**

Automatic discovery of Claude models from an Amazon Bedrock account works in Claude Desktop on 3P, the app's third-party inference deployment, for just two credential types: a bearer token, and a credential helper that prints such a token at runtime. Under the other types, such as in-app AWS sign-in or a named profile, the administrator must list the models. Entries are Amazon Bedrock inference-profile IDs like `us.anthropic.claude-sonnet-5`, and the key that holds them is `inferenceModels`.